`helper.conf` configures spiffe-helper, which keeps a JWT-SVID identity token from Idira Secure Workload Access (SWA) in a file for Claude API access. It gives the SWA Agent socket and the Anthropic audience. The Kubernetes version is:

```text
agent_address = "/tmp/swa-agent/public/api.sock"
cert_dir      = "/run/swa-agent/anthropic"
daemon_mode   = true

jwt_svids = [{
    jwt_audience       = "https://api.anthropic.com"
    jwt_svid_file_name = "token"
}]
```

On VMs and bare metal, set `agent_address` to `/run/swa-agent/api.sock`. The JWT-SVID file is written under `cert_dir`.